Every person on Helen's customer support team already uses AI alone, each with private habits and tricks. As department head, she suspects there is more to gain if people and AI agents work together as a group, but she doesn't know what the benefits would be or how to get her staff ready.

"Building effective human-agent teams" is the Claude Academy course aimed at her question. It describes the change as a move from single-player to multiplayer AI, explores the benefits of that move, and teaches how to prepare a team for the shift. The course is in beta. Helen can find it among the AI Fluency courses at academy.claude.com, where Anthropic's education team offers its courses for free.